A general counsel reads one-page visual overviews from the privacy, employment and commercial teams each week. If each arrived arranged differently, he would spend his first minute hunting for the numbers.

The dashboard template in Anthropic's claude-for-legal repository prevents this by fixing six parts in a top-to-bottom order:

1. Title and metadata, in one line: what this is, when it was generated, what it covers.
2. Summary stats.
3. The reviewer note.
4. Chart(s).
5. The table.
6. The decision tree, which asks "What next?" and offers the same options as the text output.

The template also says "No clever layouts." Its reason is the general counsel's problem: every dashboard looks the same so the reader knows where to look. Once he has read one Claude for Legal dashboard, he knows the order of the rest.